**Why does Anthropic put some features behind a dated header value instead of just turning them on for everyone?**

Those values are beta headers, and they serve as the way in to functionality that hasn't joined the standard Claude API yet. With one, you can use experimental features and new model capabilities ahead of that point. Take `managed-agents-2026-04-01`: it's the header that self-hosted workers in Claude Managed Agents require, and those workers, which run an agent session's tool calls on your own infrastructure, are in beta on all models. So when a feature lists a required beta header, read it as a sign that the feature is available to you now but still sits outside the standard API.